**How does Anthropic's startup guide separate the MVP stage from the Launch stage? They sound like the same thing to me.**

They answer different questions. Anthropic's guide "The Founder's Playbook: Building an AI-Native Startup" puts it in one sentence: "If the MVP stage was about proving your product deserves to exist, the Launch stage is about proving your business deserves to grow." At the MVP (minimum viable product) stage, the thing being tested is the product itself and whether it has a reason to be built. By Launch, the test has moved to the business around that product, and the question is whether the company has earned further growth.